**Q: I assumed the shopping and merchant agents in anthropics/commerce-agents run the same gates and pass context the same way on every Claude model. Is that so?**

No, both depend on the model generation. On the 5.5 models, such as `claude-sonnet-5-5` and `claude-opus-5-5`, the per-request context is a system message that is kept in the stored conversation. On earlier models, the same per-request context is sent as a second system block. The checks differ as well: the grounding gates and the merchant agent's staging reminder are off for the 5.5 models and on for earlier models. The config value `append_only_history`, which is true for models after Claude 5.0, picks which of these two turn loops the agent uses, according to the repository's deployment guide.